Group-based Claude Code settings are generally available, with one exception: organizations with HIPAA enabled. The feature belongs to Enterprise plans, where it lets Owners give each group of members its own Claude Code server-managed settings instead of applying a single configuration across the whole organization.